**Two sets of instructions for one stop: which wins?**

Sometimes the page for a Claude API feature, such as server tools or message threads, describes how to handle a stop, and a second set of rules covers that stop differently. The deciding question is whether the request enabled Resumable Messages. If it did, follow the Resumable Messages rules in place of the other feature's steps for that stop. The feature is in beta behind the `resumption-2026-10-08` header. Its terms come from the customer's agreement with Anthropic (the Commercial Terms of Service, for example) and the Beta Services section of the Service Specific Terms.